**Finding an external reference or onboarding time on a beta user profile**

On beta user profiles in the Anthropic C# SDK, an external user's reference lives at `external_user_details.reference_id` and the onboarding time at `external_user_details.onboarded_at`. They took over from `external_id` and `external_user_onboarded_at`, which version 13.18.0 dropped on 2026-12-07. In that release `programs` became the field to use in place of `trust_grants`, which was removed together with its type.